After buying three smaller firms, a chief technology officer finds that each one builds and ships software in its own way, and he wonders how long agreement on shared tools might take. Delivery Hero's history gives him a point of comparison. A Claude customer case study explains that many of Delivery Hero's local brands were independent startups before being acquired and ran for years with near-total autonomy over technical decisions. When Delivery Hero began centralizing around 2021, every team had different build systems, different infrastructure setups and deeply held preferences about them. Rodrigue Schäfer, Vice President of Platform at Delivery Hero, put a number on the persuasion: "Convincing everybody that a global developer platform might be a good idea took around a year and a half." He attributed the resistance to history and to engineers' attachment to whatever they already have.